A legal-research product runs many long document-analysis sessions on self-hosted Claude Managed Agents. Before enabling automated safety reviews, the engineering manager asks whether last quarter's sessions will be covered, whether the longest ones will be read, and how high the daily spend can go.

Risk detection has a limit for each question:

| Limit | Value |
| --- | --- |
| Age of a reviewed session | 28 days |
| Session size | Very large sessions are skipped by checks |
| Spend | $2,000 USD a day at list prices |

Sessions older than 28 days fall outside a check, so last quarter's older work won't be reviewed. A very large session may carry no flag simply because it was skipped, and the manager should plan a manual look at those. Only the `admin` role can see what an individual check cost.